A customer's buyer calls an account manager to ask why ten pieces cost so much more each than five hundred, and the account manager needs an answer she can give on the phone.

The answer is setup: the one-time cost of preparing a machine for the job, amortized across the quantity. The quote-build skill in Anthropic's Claude for Manufacturing plugin calls it the single most important line for understanding a make-to-order quote, because it is why unit price drops sharply with volume and why quantity breaks exist at all. The skill shows setup in two forms, as a total and as its per-unit contribution at each quantity. According to the skill, those two numbers together explain the entire shape of the price curve to a customer who asks.